An agent on Claude Managed Agents that lacks a working connector has to be told so, and its stand-in output has to be graded. One system-prompt line does the telling: "You cannot send/post X directly yet. For each action you would take, write the exact payload to the outbox instead." For grading, the rubric gains a criterion that each payload in the outbox is complete and matches its schema. Together these configure the outbox mock in Anthropic's launch-your-agent skill for Claude Code.